On-call duty at an escape-room booking platform sometimes means looking after the place where the hint-giving agent keeps its long-term notes. The engineer on shift lives in a terminal and would rather not open the application's repository and set up its environment for a one-off task.

Those notes are in a Claude Managed Agents memory store, a workspace-scoped collection of small text documents that persists across sessions and has a `memstore_...` ID. Besides the SDKs and raw HTTP, stores can be managed from the command line with the `ant` CLI. The commands share one prefix:

```
ant beta:memory-stores ...
```

Memory stores are in public beta under the `agent-memory-2026-07-22` beta header. The CLI is one more route to the resource that the Python SDK reaches through `client.beta.memory_stores`, the TypeScript SDK through `client.beta.memoryStores`, and HTTP clients through `/v1/memory_stores`.